Different kinds of Claude organization data sit behind different credentials. Daily Claude Code productivity metrics take a Console Admin API key, and Claude Enterprise engagement and adoption figures take an Analytics API key from claude.ai. Audit and compliance data has key types of its own, so an administrator who lists the keys to provision should treat it as a separate item. Because of those distinct key types, the API that serves this data, the Compliance API, comes with its own access setup.